**Q: I want `@path` mentions left unexpanded so my hooks can see file reads, but I still want the skill list. Is `CLAUDE_CODE_DISABLE_ATTACHMENTS` my only option in the Agent SDK?**

No, and it is too broad for this, since it also removes the skill list, task list nudges and file-changed notes. Set `CLAUDE_CODE_DISABLE_FILE_MENTIONS=1` through the `env` option instead. It requires Claude Code v2.1.299 or later and stops only the expansion of `@` file mentions.

With it set, Claude gets the mentioned paths together with a note to read them using its file tools. Each file read is then a tool call, so your `PreToolUse` hooks see it. In TypeScript, spread `process.env` into `env`, because that option replaces the inherited environment.